In a pull request for a structural-engineering report generator, one line changes: the drafting model goes from Claude Fable 5.1 to Claude Fable 5.2. The model that it consults for guidance stays on Claude Mythos 5.1. Staging requests all fail.

The generator uses the advisor tool, which is in beta. The drafting model is the executor, the consulted model is the advisor, and the advisor must be at least as capable as the executor. A Claude Fable 5.2 or Claude Mythos 5.2 executor accepts only those two models as advisor. Any other, including Claude Fable 5.1 and Claude Mythos 5.1, returns a 400 `invalid_request_error`.

The pull request needs a second edit: set `model` in the advisor tool definition to `claude-fable-5-2` or `claude-mythos-5-2`. Both edits ship together, and in new conversations, because changing the advisor's `model` is an edit to `tools`.